When a faster response matters and a task needs frontier judgment without deep exploration, Anthropic suggests running Claude Fable 5 at lower effort. Its examples are agentic runs consisting of many easy steps and work with a result Claude can easily check. A complex or multi-step project that Claude is expected to finish end to end calls for higher effort, where Claude Fable 5 does more planning up front and checks in more during the run. The control for this trade-off is Claude's effort setting.